**Troubleshooting: why did Claude Code stop that action?**

These answers assume the sample release gate and the sample regulated-enterprise managed settings from Anthropic's AI-native SDLC playbook (August 21, 2026).

**"Production deploys need a release authorization."** The hook script `production-gate.sh`, which runs before Bash commands, produced this. Its logic is:

```bash
shopt -s nocasematch
if ! cmd=$(jq -er '.tool_input.command'); then
   echo "The release gate couldn't read the command. Is jq installed?" >&2
   exit 2
fi
if [[ "$cmd" == *"deploy"* && "$cmd" == *"production"* ]]; then
   if [ -z "$RELEASE_APPROVAL" ]; then
     echo "Production deploys need a release authorization." >&2
     exit 2 # exit 2 blocks the action; the message goes to Claude
   fi
fi
exit 0
```

The command held both words, in any letter case, while `RELEASE_APPROVAL` was empty. An unreadable command is blocked too, and anything else exits 0.

**Claude Code won't start.** With `failIfUnavailable` set to true, it refuses to start when the sandbox cannot initialize. `requiredMinimumVersion` also refuses a version below the approved floor.

**A shell command can't reach a host.** The sandbox's OS-level allowlist, `network.allowedDomains`, blocks egress. It exists because denying the `WebFetch` tool doesn't keep shell commands off the network. When `allowUnsandboxedCommands` is false, the failed command cannot be retried outside the sandbox.

**A command can't read `~/.ssh` or see `GITHUB_TOKEN`.** The sandbox `credentials` block denies reads of `~/.ssh` and `~/.aws/credentials` and strips named secrets from each sandboxed command's environment. Without it those files stay readable by default, because `permissions.deny` governs Claude's file tools.

**A skill or MCP server from a home directory is missing.** `disableSideloadFlags` and `strictKnownMarketplaces` ensure that skills, agents, hooks and MCP servers arrive through the approved plugin marketplace, and `allowManagedMcpServersOnly` limits the tool surface to the platform team's allowlist.